Hana, the IT lead at a furniture retailer, likes a plugin's inventory connection but wants to decide centrally which of its actions Claude may take. She doesn't want to set up a second connection just to attach rules.

Claude Desktop on 3P gives her two keys for setting tool permissions on a plugin's remote MCP (Model Context Protocol) server. In both, the server's name must be exactly as the plugin's `.mcp.json` declares it.

One option is adding the server by name to `orgPluginSettings`. The other is a `managedMcpServers` entry holding `"transport": "policy-only"`, the server's `name`, and a `toolPolicy` with the permissions. Such an entry connects to nothing and only carries the policy.

The two don't combine. Once a policy-only entry exists for the inventory server, Claude Desktop ignores `orgPluginSettings` for that server.